**A failed action comes back as a result**

When a newsletter search or an archive call fails in the email-agent demo from `claude-agent-sdk-demos`, the caller gets an ordinary return value marked `success: false` instead of an exception. The failure is logged first, with `"error"` as the second argument to `context.log`, and the returned text includes `error.message`.

```typescript
context.log(`Failed to archive newsletters: ${error}`, "error");
return {
  success: false,
  message: `Failed to archive newsletters: ${error.message}`
};
```

These TypeScript lines sit in a catch clause, because the demo's example action handlers (the functions behind its one-click buttons) wrap their email operations in try/catch.